At lab meeting, a research technician named Sam showed an AI-assisted slide he had barely looked at. A colleague asked how many samples had been dropped, and neither Sam nor the slide had an answer.

The Claude Academy course AI Fluency for Scientists (beta) handles both gaps in its worked example, which turns drug-response measurements into one slide in four steps. Step 1, cleaning the data, has two outputs: a clean table and the list of removed samples. That list is passed to step 4, drafting the slide, along with the figure and the test results, so the lab can see what was left out.

The output of step 4 is only a draft. The scientist reads it before anyone else sees it, which is the check Sam skipped.